**If my app sends a blank message into a live Agent SDK session, does that kill the session?**

It doesn't. When a message made up only of spaces, tabs, or newlines reaches a running Agent SDK session, or a Claude Code session started with `--input-format stream-json`, Claude Code ends that turn without calling the model. The session remains usable, so you can send another message with visible text.

The refusal reaches you in two places, as an informational message and as the turn's result text:

```text
Blank prompt — the message was only whitespace, so nothing was sent to the model.
```

A blank prompt argument or blank piped stdin for `claude -p` is handled differently: there, `claude` exits with an error.